An operations developer for a retail inventory assistant set up a mail filter that opens a ticket whenever Anthropic writes about a model being shut down. The assistant runs on Claude Platform on AWS, and he considers the filter his whole warning system.

That setup leaves a gap. Anthropic's retirement emails go to customers with active deployments of the model on the Claude API. Anyone using Claude through a cloud platform, even one that Anthropic operates, should check which retirement dates apply instead of relying on an email.

Claude Platform on AWS is Anthropic-operated, so the dates on Anthropic's model deprecations page apply to it, and he should review that page regularly. The same holds for Microsoft Foundry and Claude Models on Google Cloud (Anthropic managed). Partner-operated platforms, namely Amazon Bedrock and Claude Models on Google Cloud (Google managed), set their own schedules and have their own model tables.